"Make sure I never walk into a meeting unprepared. The evening before, compile a one-page brief across our emails, shared docs, and past notes." A request like this hands over a standing responsibility, where "Pull together a brief on this company before my 2 pm meeting" covers only one occasion. The broader form suits Claude Duet, the agent in research preview, because it watches over work while the person is away and can act without a fresh prompt, which allows more ambitious or long-running asks.